A courier dispatch assistant builds its request bodies with a serializer that writes unset fields as `null`. The first turn succeeds. The second returns a 400, and the log line meant to show the error code is blank.

The assistant uses message threads, a beta on the Claude Messages API (header `message-threads-2026-08-12` on every request). A continue request sends only the messages since the previous response and must leave out `system` and `tools`. Sending either, even as `null`, is a 400. Some thread 400s carry no `error_code`, and this is one of them. A continue request without `previous_message_id` is another.

The fix is to omit those keys entirely and send the complete field:

```json
"thread": {"type": "continue", "previous_message_id": "<previous response id>"}
```

The error handler also needs a branch for 400s in which `error_code` is absent.